# FAQ: Access, Rates and Token Counts for Claude Mythos and Claude Fable

Prices are in USD per MTok, meaning per million tokens.

**Can any organization call a Claude Mythos model?**
No. Claude Mythos 5.2, 5.1 and 5 carry a limited availability label. Limited-access models are offered only to organizations that Anthropic has verified through one of its verification programs, such as the Cyber Verification Program.

**How does a team ask for access?**
It applies to whichever verification program covers its use case.

**Does a Mythos model cost more than the Fable model with the same version number?**
It does not. The listed rates match version by version:

| Models | Input | 5-minute cache write | 1-hour cache write | Cache hit | Output |
| :-- | :-- | :-- | :-- | :-- | :-- |
| Fable 5.2, Mythos 5.2 | $8 | $10 | $16 | $0.20 | $40 |
| Fable 5.1, Mythos 5.1 | $10 | $12.50 | $20 | $0.25 | $50 |
| Fable 5, Mythos 5 | $10 | $12.50 | $20 | $1 | $50 |

**Which version has the lowest rates?**
The 5.2 pair is cheaper than both older pairs in all five columns.

**What separates the 5.1 prices from the 5 prices?**
Cache hits alone, which are reads of a stored prompt prefix. Reading 40 MTok from the cache costs $10 on Fable 5.1 and $40 on Fable 5.

**Can token counts from Claude Sonnet 4.6 be reused for an estimate?**
Not directly. Claude 4.7 and later models, and Claude Mythos Preview, have a newer tokenizer that yields approximately 30% more tokens for identical text than the one in Claude Sonnet 4.6 and earlier models. The exact increase depends on content and workload shape. That tokenizer contributes to the newer models' improved performance on a wide range of tasks.